Hana is writing an onboarding guide for the two junior developers joining her logistics startup. Her old instructions told them to scroll the left-hand list until they found a page. She needs to describe what actually happens now when someone clicks an item in the sidebar.

In the Claude Console's new navigation, the sidebar is made up of sections, which are groups of pages such as Messages and Agents. Each section opens its own short menu. Anthropic's changelog adds that some sections have a new overview page; it does not say that all of them do. Hana's guide can therefore tell the developers to open a section, choose from the short menu that appears, and expect an overview page in some sections but not necessarily in every one.